**When another organization has data controls on a Google Cloud project**

A Google Cloud project may already have data controls switched on by some other organization, or that organization may have switched them off only recently. The Claude API beta reference covers both situations with one HTTP 409 error, and the length of the wait is stated in the message that comes with it. Its details arrive as a `BetaGCPProjectControlledByAnotherOrganizationErrorDetails` object, and the error code to look for is `gcp_project_controlled_by_another_organization`.